**What has to be in the incident plan for CVP Specialized Access?**

Three things. At the Specialized Access level of Anthropic's Cyber Verification Program (CVP), the documented procedure for suspected compromise or misuse of the grant must cover:

1. Credential revocation.
2. Seat suspension.
3. Notifying Anthropic.

A plan that handles only the internal steps of revoking and suspending is incomplete without the notification step. Two related rules set time limits. Specialized Access customers must be able to revoke any compromised credential or identity within 24 hours. At every access level, suspected breaches or misuse involving the grant must be reported to Anthropic within 72 hours, or within 24 hours for a security incident. A government entity can satisfy the Incident Procedure requirement through a FISMA Authority to Operate with an annual independent Inspector General assessment against NIST SP 800-53, or an equivalent national scheme.